**Why would the API say a session is "running" when the stream literally just told me it's idle?**

The two views are briefly out of step. The Claude Managed Agents SSE (server-sent events) stream emits `session.status_idle` slightly before the session's queryable status reflects the change. A client that breaks on idle and immediately calls `sessions.delete()` or `sessions.archive()` can land in that gap and get a 400 with "cannot delete/archive while running."

Since it's a race, the error is intermittent: the same code passes on one run and fails on the next. Before deleting or archiving, poll `sessions.retrieve()` until the status is no longer `running`. An open workflow run can also cause a 400, even on an `idle` session.